The component named earnings-reviewer, part of the Earnings Reviewer plugin in the Claude marketplace, processes an earnings event end to end. According to the plugin's listing, it reads the call transcript and filings, updates the coverage model, and drafts the post-earnings note. It is meant to be used when a covered name, meaning a company already under coverage, reports its earnings.